Long eval runs against a Claude app call for more than a loop over test cases. They need to resume, with filenames that track each repetition of a case. They need jittered backoff, a wall-clock ceiling on every case, an assertion on the served model, and a sidecar for failures. Handling for a frozen pairwise reference, a read-only `_state.json` and a gate on harness integrity round out the list. All of these ship prebuilt in the Claude API skill's `runner-scaffold.mjs`.